**My app needs to call models and also create sessions, vaults and memory stores in Claude Managed Agents. Is `AnthropicFullAccess` my only ready-made option on Claude Platform on AWS?**

No. Attach `AnthropicLimitedAccess`. It starts from everything in `AnthropicInferenceAccess`, which lacks the Managed Agents write actions, and adds every Claude Managed Agents action: agents, sessions, environments, vaults, memory stores, webhooks and self-hosted environment work.

Two details matter before you attach it. `AssumeConsole`, the action that opens the Claude Console, is included only under a condition, so console access isn't automatic. The policy also carries the broad `Get*` and `List*` read wildcards, which let the app's principal read content in every workspace.